**Decision guide: does the Autodesk Fusion connector for Claude suit your work?**

The Autodesk Fusion plugin in the Claude marketplace is for creating, modifying, and inspecting CAD geometry in Fusion. Its connector is the Fusion MCP server, which attaches Claude to a live Autodesk Fusion session. These questions help in judging the fit.

**Do you want Claude to act inside Fusion itself?** That is the purpose of the server. It allows Claude to send tool requests and to perform real-time modeling and command-based operations directly in Fusion.

**Would you like to run Fusion operations from Claude?** The feature called live command execution covers this. Without leaving Claude, a user can execute operations such as creating primitives, applying modifications, and querying design data. The listing offers these three as examples of Fusion operations.

**Where will the server run?** It runs on your own machine, and the connection is described as local-only. According to the Autodesk Fusion listing, this arrangement keeps your design data private and secure.

**Which terms govern the connector?** Your use of it is subject to the Autodesk Terms of Use. They are at https://www.autodesk.com/company/terms-of-use/en/general-terms.

**Do you have Fusion?** The server requires Autodesk Fusion, and the listing points people who lack it to Autodesk's download page.

The connector fits a person who works in a live Fusion session, wants to issue modeling commands and data queries from Claude, can run the server on the local machine, and is prepared to use it under Autodesk's terms.